When an organization needs to see or change which repositories a Claude Tag bundle holds, the endpoint is /v1/organizations/claude_tag/bundles/{bundle_id}/repositories. A GET there reads them and a POST there updates them, and the Anthropic Python SDK represents both responses with one type, `BetaClaudeTagBundleRepositories`. The beta resource that wraps these requests is `client.beta.organization.claude_tag.bundles.repositories`, whose `retrieve` method takes only the bundle's ID and whose `update` method takes the ID plus keyword parameters.

```python
# client is an Anthropic Python SDK client
repos = client.beta.organization.claude_tag.bundles.repositories.retrieve(
    bundle_id
)  # BetaClaudeTagBundleRepositories
```